# Troubleshooting: a Claude Enterprise migration entry stuck at `in_progress`

**Symptom.** While moving Claude Desktop from a cloud provider to Claude Enterprise, a user's entry in the status file `history-import-status.json` keeps showing `in_progress`. Its `pending` field names the migration steps that haven't run.

**Causes that hold the entry back**

- The user hasn't opened Claude again.
- Tasks in Claude Enterprise run only in the VM sandbox, so the migration waits.
- The skills settings in the organization are still turned off.
- Anthropic has paused one of the steps.

**Cases where the entry is already finished**

*Only `skills` is pending and scanning is locked off.* Some organizations have **Skill and plugin security scanning** locked off for a reason unrelated to HIPAA; zero data retention and customer-managed encryption keys are examples. There the entry keeps `in_progress` with `skills` as its single pending step. It does so even for a user whose Claude (third-party) folder, the data of the cloud provider app, contains no chats or sessions. Record the entry as finished.

*The organization is HIPAA-ready.* The result depends on the app version. Claude Desktop 18.19841.0 and later don't keep `skills`, `plugins`, or `marketplaces` in `pending`. On an older release, the entry stays `in_progress` with `skills` pending, and `plugins` and `marketplaces` can be listed as well. Provided no other step name appears in `pending`, record that entry as finished.

**If the file was deleted.** Claude recreates `history-import-status.json` the next time the app opens while signed in to your organization.